Seeing what the `anthropic` package logs while it talks to the Claude API takes an environment setting. The Anthropic Python SDK writes its log output by way of Python's built-in `logging` module once logging has been enabled. To enable it, define a variable in the environment and choose between two values, `info` or `debug`. That variable is `ANTHROPIC_LOG`, so a typical setting reads `ANTHROPIC_LOG=info`.